**Q: Thinking that isn't returned to me can't use up my output limit, can it? I sized `max_tokens` on Claude Sonnet 5.5 to match our usual answer length.**

It can. With Claude Sonnet 5.5, thinking counts toward `max_tokens` even when the thinking content isn't returned to you. A limit that matches only the visible answer, as you would choose for a request without thinking, leaves no allowance for the reasoning, and the reply can be cut off.

Size `max_tokens` to hold both parts: the thinking and the reply that you expect. The effort level affects how much room that takes, since effort controls how much the model thinks, and both thinking and replies get much longer at `xhigh` and `max`. For agentic coding, use the model's maximum of 128,000 and stream the response.